Before wiring up a reporting job, an administrator at a Claude Enterprise organization wants a quick terminal check that his key can fetch company-wide usage since the start of September 2026.

One curl call to the Get Activity Summaries endpoint does it. The request is a GET, written with `-G` and with `starting_date` passed as a query parameter:

```bash
curl -G https://api.anthropic.com/v1/organizations/analytics/summaries \
    -H 'anthropic-version: 2026-10-21' \
    -H "Authorization: Bearer $ANTHROPIC_API_KEY" \
    -d 'starting_date=2026-09-01'
```

The key in `ANTHROPIC_API_KEY` travels as a bearer token and must have the `read:analytics` scope. `starting_date` is an inclusive UTC date in YYYY-MM-DD format, no earlier than 2026-01-01. Because the call omits `ending_date`, the final entry covers the most recent available day, and data typically lags by one day. The range may span at most 366 days.